**Worked example: closing a personal Claude account without losing work**

Tomás plans to close his personal Claude Pro account and open a new personal account later. He assumes a data export will preserve everything and let him load it back in. Several details change his plan.

First, the export won't seed the new account. Exported Claude data can't be imported into another personal account, and migration between personal accounts isn't supported, so the export serves as a copy he keeps.

Second, he checks what that copy holds. It has his conversation data, account user data, voice recordings he shared with Anthropic, and saved monthly recaps, with some exceptions. The original files he uploaded aren't in it, and his saved Personal Finance dashboard isn't included yet.

Third come his artifacts. A link to an artifact opens only for someone signed in with an active Claude account that has access to it, and only while the artifact is still available. Once his account is deleted or closed, he can't open those links. The export emailed when a personal account closes doesn't include artifacts at all. So, while the account is active, Tomás opens each artifact he wants and exports or downloads it wherever that option is available.

Finally, he notes how the closure email works. A link sent because a personal account closed can't be replaced by repeating the export. Should it expire or fail to open, he needs to contact Support soon, since the export can't be resent after the account's data is deleted. For someone who belongs to an organization, an owner may need to make that contact.